**Which models support structured outputs, according to Terraform**

To find out whether a model supports structured outputs, a Terraform configuration using the Anthropic Terraform provider (public beta) can list models with the `anthropic_models` data source and inspect one true-or-false value per model entry. Because the value is read-only, it is reported by the provider and not set in configuration. It is the `supported` attribute of `items.capabilities.structured_outputs`.

```text
items.capabilities.structured_outputs
  supported  (Boolean, read-only)
```